**Q: Zoom Rooms Content scopes in the Zoom plugin: how many resource names, and which?**

Four. In the granular scopes reference that ships with the Zoom plugin for Claude (anthropics/knowledge-work-plugins), the resource is the third part of a scope string such as `zoom_rooms:read:background_library_folder:admin`. The endpoints listed under Zoom Rooms Content use these resources:

- `digital_signage_library_playlists`
- `digital_signage_library_contents`
- `background_library_content`
- `background_library_folder`

The first two cover the Digital Signage library, and the last two cover the Zoom Rooms background image library. Note the spelling: the Digital Signage resource ends in the plural `contents`, while the background image resource ends in the singular `content`.